**Q: Which skills come with the RingCentral plugin for Claude?**

The plugin's listing in the Claude marketplace names these six skills under "What's included":

- **call-followup-email** drafts, and optionally sends, a follow-up email from a recent RingEX phone call.
- **call-recap** recaps a specific recent call from the user's own call history.
- **colleague-lookup** finds a colleague in the company directory or the user's personal contacts.
- **communications-brief** produces a brief of RingEX Phone communications over a time window the user picks.
- **fax-inbox** lists recent faxes and reads back details of the selected one.
- **manage-adaptive-cards** composes, posts, updates and deletes Adaptive Cards in RingCentral Team Chat.

The first five descriptions refer to RingEX phone data, while manage-adaptive-cards works in Team Chat.